**What a Claude Code mod is**

A mod in Claude Code is a plugin that runs code inside Claude Code itself. That code executes with the permissions of the user who installed the plugin, and it isn't sandboxed. Starting with Claude Code v2.1.286, mods are enabled by default, so an administrator who deploys no mod settings should expect users on those versions to be able to run them.